A technical writer runs Claude Code non-interactively with `claude -p` to draft changelogs, then resumes the session later to refine them. One afternoon, stderr showed this after a run:

```text
Error: Claude Code could not save all of this session's transcript under /Users/you/.claude because the disk is full (ENOSPC). If you resume this session, part of the conversation may be missing. Free up space on that disk before the next run.
```

A `Claude Code could not save` line after a `claude -p` run means the disk is full or the disk quota is used up, so Claude Code couldn't save everything from that run. Here the unsaved item was part of the transcript, the saved record of the conversation. The writer should expect possible gaps when resuming that session, and should free space on that disk before running again.